Every 5–15 minutes, Claude Desktop on third-party (3P) polls for the Claude Code model catalog, a set of signed picker metadata. In the background or when a session starts, it also retrieves the VM workspace bundle and the Claude CLI binary. All of these come from one host, which firewall rules must always allow on standard-installer devices regardless of settings: `downloads.claude.ai`.